A cloud engineer setting up Claude Code's self-hosted Agent Proxy in a new network sees `source IP is not in this environment's allowed_source_cidrs allowlist`. He assumes the proxy's address is the problem and gets it added, but the message keeps appearing.

An environment's `allowed_source_cidrs` address list can limit the environment to the outbound addresses it names, and the fix is to add the outbound address of the machine that was refused. That machine isn't always the proxy. It can also be an orchestrator, or a runner (which runs sessions) that registers directly instead of through the proxy. Once he knows which machine was turned away, the organization admin who set the list can add its address, or he can contact his Anthropic account team to add it.